**Comfort level decides the oversight setting in Claude Code**

How closely you want to watch Claude work is a personal preference, and Claude Code treats it that way. One person may want to approve every step, another only the commands beyond file edits and common filesystem operations, and a third may prefer no routine prompts at all. Those preferences correspond to the Manual, Auto-accept and Auto permission modes, selected with Shift + Tab, and no single one is the correct answer for everyone.